An agent emits five events during the thirty seconds that its client is disconnected. When that client opens a new stream on the Claude Managed Agents session, those five events are not replayed, because the transport is SSE (server-sent events), which cannot send past events again. They are available in the session's event history, though. The fix reads that history first and the live stream second, deduplicating on event ID as the stream catches up. The method that returns the history is `events.list()`.